Daniel maintains a service that drafts property listings for an estate agency. His instructions to Claude have grown into one long paragraph that mixes rules, property details and a sample listing, and the drafts come back uneven. He wants to learn how to write better instructions instead of adding more sentences.

Claude Academy's course "Claude with Google Cloud's Vertex AI" has a module for this, called "Prompt engineering techniques". After an opening Prompt engineering lesson, it covers four techniques:

- Being clear and direct
- Being specific
- Structure with XML tags
- Providing examples

For Daniel's tangled paragraph, the XML tags lesson is the one about structure, and Providing examples relates to his sample listing. The module is third in the course, following Prompt evaluation, and a quiz on prompt engineering techniques closes it.